# Design note: compaction in the tool runner moved to the server

**Scope.** Anthropic Python SDK, version 1, for agents built on the beta tool runner, `client.beta.messages.tool_runner()`.

**What compaction is.** Compaction summarises a conversation once it reaches a token threshold. In `0.x` the tool runner could do this on the client, configured by the `compaction_control=` argument and its `CompactionControl` dict. Producing the summary that way took an additional round-trip from the client.

**What changed.** Version 1 removed the argument and the dict. Server-side compaction takes over, and the summary is produced inside the API.

**Configuration.** Server-side compaction is a beta, switched on with the `compact-2026-01-12` flag in `betas`. The old threshold becomes the `trigger` of a `compact_20260112` edit under `context_management`:

```python
# 0.x
runner = client.beta.messages.tool_runner(
    ...,
    compaction_control={"enabled": True, "context_token_threshold": 100_000},
)

# version 1
runner = client.beta.messages.tool_runner(
    ...,
    betas=["compact-2026-01-12"],
    context_management={
        "edits": [
            {"type": "compact_20260112", "trigger": {"type": "input_tokens", "value": 100_000}}
        ]
    },
)
```

**Constraint.** The trigger `value` has a floor of 50,000 tokens. A `context_token_threshold` that was set lower than that cannot be carried over as it stands and must be raised.

**Further options.** Server-side compaction also offers `pause_after_compaction` and custom `instructions`.

**A related edit in tool code.** Agents that import from the SDK's agent toolset module have one rename to make in the same upgrade: `anthropic.lib.tools.agent_toolset.READ_MAX_BYTES` no longer exists, and `DEFAULT_MAX_FILE_BYTES` from the same module is used in its place.